**Is this still a preview on Foundry or Google Cloud?**

*A release manager:* Our rule is that only stable features ship. We call Claude through Microsoft Foundry and Google Cloud, and I assumed that retrying a refused request on a second model was beta there. What's the status?

*Answer:* It is stable on both, and on every other platform listed for it. Retrying a refused Claude request on another model, where your code sees `stop_reason: "refusal"` and resends, has stable status on these seven:

- Claude API
- Amazon Bedrock
- Amazon Bedrock (bedrock-runtime)
- Claude Platform on AWS
- Claude Models on Google Cloud (Anthropic managed)
- Claude Models on Google Cloud (Google managed)
- Microsoft Foundry

Both Google Cloud variants are included, so your rule is met with either one.